A developer at a logistics firm connects a slow route-planning MCP server to an app built on the TypeScript Agent SDK. Quick calls display properly, but for long ones the result panel shows only stand-in text and never the routes.

When Claude Code moves a long MCP tool call to the background, the `tool_result` block for that call holds only a placeholder. The real result arrives in an `SDKTaskNotificationMessage`, the message with `type: "system"` and `subtype: "task_notification"` that reports a background task's end. The app pairs the notification with the original call through `tool_use_id`.

```typescript
const pending = new Set<string>(); // tool use IDs the app is still waiting on

function onNotification(message: SDKTaskNotificationMessage) {
  if (message.tool_use_id && pending.delete(message.tool_use_id)) {
    console.log(message.status, message.summary);
  }
}
```

`tool_use_id` is optional on this type, so the code checks for it before matching.